A treasury operations specialist runs a file export that fails if the steps happen out of order, and downstream teams expect the output to look identical every day. She wants Claude to handle it without improvising.

For tasks like this, the skill-creator skill in Anthropic's financial-services repository recommends low freedom: specific scripts with few parameters. A skill is a package of instructions and resources that extends Claude's capabilities, and the guide says its specificity should match how fragile the task is. Low freedom is for cases where operations are fragile and error-prone, where consistency is critical, or where a specific sequence must be followed. Her export matches each of these. The practical step is to put the exact sequence into a script with as few adjustable options as possible, which the guide likens to guardrails on a narrow bridge with cliffs.